**Reviewing a teammate's PR that moves our site filters from a Messages API call onto an agent. The field names didn't change, so is it a clean port?**

The names do carry over: Claude Managed Agents (beta, header `managed-agents-2026-04-01`) uses `allowed_domains` and `blocked_domains` on the `web_search` and `web_fetch` entries of the agent toolset, as the Messages API server tools do. Check the PR for four differences:

1. Each list holds at most 64 domains.
2. A `web_fetch` domain cannot include a path, so `example.com/*` must become `example.com`.
3. Every domain must be ASCII. The Messages API accepts Unicode entries, though it recommends against them.
4. `max_uses`, `citations`, and `cache_control` are not available on the toolset.

Format and limit violations in the lists are rejected with a 400 `invalid_request_error`.